`WithoutOpenTelemetry`, from the Anthropic Go SDK's `option` package, is a client option that is called with no arguments. Supplying it to the constructor yields a Claude API client that does not use OpenTelemetry, the tracing framework the SDK can report spans through:

```go
quietClient := anthropic.NewClient(option.WithoutOpenTelemetry())
```

The choice is made at construction time, and it applies to the client being built, here held in `quietClient`.